Safety evaluation results and deployment decisions are a separate matter from model IDs, prices, and token limits, and Anthropic writes them up in a document of their own. A developer asked by a colleague how Claude Haiku 5.5 was assessed for safety, or what was decided about deploying it, can point to that document: the Claude Haiku 5.5 system card.